**Matching tool outputs to requests in a lab-data cleaner**

A university lab's Python agent tidies instrument exports. After each Messages API response, it walks the content blocks, finds every `tool_use` block (Claude's request to run a tool), executes it and loops back with a `tool_result` message:

```python
for block in response.content:
    if block.type == "tool_use":
        result = execute_tool(block.name, block.input)
```

Claude Managed Agents, in beta with header `managed-agents-2026-04-01`, splits this work in two. Built-in tools, enabled with `{"type": "agent_toolset_20260401"}` in the agent's `tools`, run automatically inside the session sandbox, and the lab's code does nothing for them. Custom tools, such as a lookup in the lab's own instrument registry, are the only ones the client handles. They show up as `agent.custom_tool_use` events, and the client replies with `user.custom_tool_result`.